**Calling Get File Metadata with curl**

Get File Metadata, a beta files endpoint of the Claude API, can be called from a shell with curl against `api.anthropic.com`. The command puts the file's ID, stored in `$FILE_ID`, at the end of the URL. It sets `anthropic-version` to `2026-10-21` and passes the API key from `$ANTHROPIC_API_KEY` as a Bearer token in the `Authorization` header.

```bash
curl https://api.anthropic.com/v1/files/$FILE_ID \
    -H 'anthropic-version: 2026-10-21' \
    -H "Authorization: Bearer $ANTHROPIC_API_KEY"
```